A QA engineer needs realistic test data for a screen that lists roles in a Claude organization. So far he has filled it with entries such as "role1" and "some text", which say little about how real wording will wrap.

The example 200 response of the List Compliance Roles endpoint of the Claude Compliance API (`GET /v1/compliance/organizations/{org_uuid}/roles`) makes a better fixture. It shows one role whose `name` is "Organization Admin" and whose `description` is "Full administrative access to organization settings and members":

```json
{
  "data": [
    {
      "id": "rbac_role_01SGBg3kEnZrdsVR2QmyJbvD",
      "created_at": "2025-03-12T18:22:41.123456Z",
      "description": "Full administrative access to organization settings and members",
      "name": "Organization Admin",
      "updated_at": "2025-03-14T09:05:17.456789Z"
    }
  ],
  "has_more": true,
  "next_page": "cGFnZV90b2tlbl9leGFtcGxlXzE3MzQ1Njc4OTA="
}
```

These are example values. To see his own organization's roles, he calls the endpoint with its UUID as `org_uuid`.